**Code review: adding a `/budget-impact` command (Claude Agent SDK, Python)**

The change under review adds a custom slash command, a prompt template that users trigger by shorthand, and calls it like this:

```python
async with ClaudeSDKClient(
    options=ClaudeAgentOptions(
        model="claude-opus-5-5",
        cwd="chief_of_staff_agent",
    )
) as agent:
    await agent.query("/budget-impact hiring two senior engineers")
```

**Comment 1: `setting_sources` is missing.** This option of `ClaudeAgentOptions` governs which filesystem settings the SDK reads, among them CLAUDE.md, slash commands, hooks and subagents. The author assumed that omitting it loads nothing. Since claude-agent-sdk 0.2, omitting it loads every source, just as interactive Claude Code does, so the personal `~/.claude` settings of whoever runs the script come along too. Isolation requires `setting_sources=[]`, but this agent needs its command, so the explicit value should be `setting_sources=["project"]`, which loads only the project's `.claude/` directory.

**Comment 2: the template file is incomplete.** A command belongs in `.claude/commands/` as a markdown file, and the new file is in the right place. It contains only the prompt, however. Follow the layout of `.claude/commands/slash-command-test.md` in the Claude Cookbook chief of staff project: frontmatter (a metadata block) with the two fields name and description, and then the prompt that the command expands into.

**Comment 3: the placeholder does not fit the input.** The prompt reads "Estimate the budget impact of $1". The forms `$1`, `$2` and so on are positional arguments. This command passes one free-form phrase, so use `$ARGUMENTS`, which carries the full argument string: "Estimate the budget impact of $ARGUMENTS".